**Decision Guide: Which Bright Data Prompt Fits the Task?**

In Claude Code, the Bright Data plugin responds to prompts written in ordinary language, and the wording determines which capability comes into play. The table matches goals to the example prompts in the plugin's Claude marketplace listing.

| Goal | Example prompt | Result |
|---|---|---|
| Read a page whose URL is known | "Scrape https://example.com as markdown" | The page as clean text |
| Find pages on a topic | "Search Google for 'best hiking trails in Colorado'" | Google results in structured JSON |
| Collect details from a supported platform | "Get the product details from this Amazon URL" | Structured data |
| Create a scraper for a site | "Build me a scraper for product listings on this site" | The guided scraper builder launches |
| Combine searching and scraping | "Use Bright Data MCP to search and scrape results about renewable energy" | The suite of MCP tools is orchestrated |

Choose one of the first three rows when a direct request for content is enough: a page, a set of search results or data from a supported platform.

Pick the fourth row when the thing you want is the scraper itself. Asking the agent to build one starts the guided builder.

The last row suits complex data collection workflows. The plugin provides access to 60+ MCP tools, which the listing describes as being for advanced browser automation and data collection, and a prompt of the "Use Bright Data MCP" form draws on that full suite.